Marco's teammate fetched the company's project label names with the `ant` CLI and got results. Marco then wrote the same request by hand with curl, using the same key, and got a `404`. He checked the URL three times and found no typo.

His request to List Project Tag Keys (`GET /v1/organizations/apps/project_tag_keys`) in the Claude Admin API was missing the beta header. Every request to this endpoint must include `anthropic-beta: ce-project-tags-2026-10-09`, and a request without it returns `404`. The SDKs and the `ant` CLI send the header automatically, which is why his teammate never had to type it. With raw HTTP, Marco adds it himself:

```bash
-H 'anthropic-beta: ce-project-tags-2026-10-09'
```

The same `404` also comes back for an organization that doesn't have access to project tags, a beta for eligible Claude Enterprise organizations.